**`UserMessageParam`, `AssistantMessageParam` and `SystemMessageParam`**

These three types each describe a Claude API message of one role in the Anthropic SDK versions built for API version `2026-10-21`. Together they form the `MessageParam` union, which used to be a single type for all roles. The beta side mirrors this: `BetaMessageParam` is the union of `BetaUserMessageParam`, `BetaAssistantMessageParam` and `BetaSystemMessageParam`. The requests the SDK sends keep the same fields and values as before.